One shared helper builds every tool reply in a municipal permit office's automation, whether the call was a database lookup or a mouse click. The developer is adopting the `computer_toolset_20260801` toolset, the version of Claude's computer use tool that splits actions into member tools such as `screenshot` and `left_click`, and asks whether the helper can be reused untouched.

It needs two adjustments for member calls. First, every `tool_result` that answers one must include this field, echoing the value on Claude's `tool_use` block:

```json
"toolset_name": "computer"
```

Second, these results may contain only `text` and `image` content, so the helper can't attach any other content type to them. A screen capture goes back as an image and a status message as text. The rule covers every member call, including those skipped after an earlier action in the same turn failed.